**Side by side: search results in the Messages API and in Managed Agents**

A `search_result` block wraps a piece of your own text with a source and title so that Claude can cite it. Claude Platform's two products handle these blocks differently.

| Question | Messages API | Managed Agents |
| --- | --- | --- |
| Inside a tool result? | Yes | Yes |
| Directly in a user message? | Yes | No; tool results are the only accepted location |
| Product-specific note on citations | They appear on response text blocks once enabled | Set `citations.enabled` to `true` on each block; `agent.message` events carry no citations |

The first two rows matter because the delivery routes serve different needs. Sending blocks back from a custom tool supports dynamic retrieval, where content is fetched while the conversation runs and Claude cites it in the reply. Placing blocks at the top level of a user message fits material you already fetched or cached. On the Messages API both routes get automatic citations when citations are on. A Managed Agents design that planned to paste cached results into a user message has to deliver them through a tool result instead.

An interface that reads citations from `agent.message` events will find none there, even with `citations.enabled` set to `true`.

The feature itself is stable. It is offered on the Claude API, Amazon Bedrock (bedrock-runtime included), Claude Platform on AWS, Claude Models on Google Cloud in both the Anthropic managed and Google managed forms, and Microsoft Foundry. It is ZDR-eligible, subject to restrictions on Covered Models.